**Q: I saw that 57% of organizations run multi-step agents in Anthropic's 2026 State of AI Agents Report. I assume most of those are fully autonomous agents working on their own?**

No, the autonomous group was the smallest of the three that make up that 57%. The 2026 State of AI Agents Report split the figure this way: 29% of organizations ran multi-step agent workflows within a single department, 16% ran them across functions or end-to-end processes, and 12% had agents operating autonomously on complex tasks with limited human oversight. The largest group therefore kept its multi-step agents inside one department. Even the 12% group was defined by limited human oversight, which is different from having no oversight at all.